The effort setting in Claude Chat and Cowork changes what happens before the first reply appears. At a higher level, Claude thinks longer, makes more tool calls and checks more of its work. It might attempt an approach, review its own output and redo the parts that failed. At a lower level, Claude takes a quicker and more direct pass, with briefer thinking and fewer checks, and the answer arrives sooner.